Take a job with 4 million input tokens and 200,000 output tokens. At $10 per million in and $50 per million out, the bill is $40 plus $10, or $50 in total. Submitting the same job through the Batch API halves both parts, because batch requests are 50% off on input and on output, and the total becomes $25. Those base rates are the ones Anthropic charges for Claude Mythos 5.1 (`claude-mythos-5-1`), which requires verification through an Anthropic verification program.